The Zoom plugin's `build-zoom-video-sdk-app` skill, in anthropics/knowledge-work-plugins, lists official Zoom Video SDK sample repositories hosted under github.com/zoom, each tagged with a type:

- Web: `videosdk-web-sample`
- Web NPM: `videosdk-web`
- Auth: `videosdk-auth-endpoint-sample`
- UI Toolkit Web: `videosdk-zoom-ui-toolkit-web`
- UI Toolkit React: `videosdk-zoom-ui-toolkit-react-sample`
- Next.js: `videosdk-nextjs-quickstart`
- Telehealth: `VideoSDK-Web-Telehealth`
- Linux: `videosdk-linux-raw-recording-sample`

The UI Toolkit is the SDK's set of pre-built components for the web.